`response_type=code` and `code_challenge_method=S256` are the fixed entries in the query string of a Sign in with Claude authorization URL (Claude Platform, beta). Beside them go `client_id`, `redirect_uri`, `scope` (for example `openid email`), `state`, `nonce` and `code_challenge`, the `S256` hash of the PKCE code verifier. The verifier itself is never part of this URL, which points at `https://auth.claude.com/oauth/authorize`.